**Q: Two people filled in the same scheduled task form. One task's runs show in our Compliance API remote session list and the other's don't. The second person added a GitHub event trigger. Related?**

Very likely. Adding a GitHub event trigger in the scheduled task form is one way a user creates a Claude Code cloud scheduled task. Adding a repository or an API trigger are two other examples.

The distinction matters for Claude Enterprise organizations that use the Compliance API. Its remote session list returns cloud runs of Cowork scheduled tasks, but most runs of a Claude Code cloud scheduled task don't appear there. The exception is a run that belongs to a project in the new projects experience, which the list can return.